**Q: Why would the product-legal plugin mark every citation as unverified, and how do I fix that?**

That happens when no research tool is connected. The cold-start-interview skill of the product-legal plugin, in Anthropic's claude-for-legal repository, has Claude advise connecting one before your first launch review. Without a research tool, the plugin flags every citation as unverified. With one, it verifies citations against a current database.

How you connect depends on where you run the plugin. In Cowork, add the connector under Settings → Connectors. In Claude Code, authorize it when a skill prompts you. This advice is one of the closing steps after the interview writes your practice profile, the plugin's configuration file.